**Q: Our lab is on a Team plan. Can each of us just switch on Claude Science ourselves?**

Not until an Owner has set it up. On Team and Enterprise plans, Claude Science (the beta research toolset in Claude) is enabled in two stages. First, once it is available for your organization, an Owner opens **Organization settings > Claude Science**, selects **Set up**, and follows the steps.

After that, each member visits claude.ai/science and selects **Turn on Claude Science**. Members can skip this if an Owner already installed it for them. If set-up asks the Owner to turn on **Chat and Cowork unified**, the Owner should first check who would receive it, because that can be the entire organization.